**Q: Does Anthropic's knowledge-work-plugins repo have anything for putting Zoom Contact Center into an iPhone app?**

Yes. The partner-built Zoom plugin in the `anthropics/knowledge-work-plugins` GitHub repository includes a skill named `contact-center/ios`. Its file is at `partner-built/zoom-plugin/skills/contact-center/ios/SKILL.md`. The skill covers the Zoom Contact Center SDK for iOS, and its description says to use it for native iOS chat, video, ZVA and scheduled callback integrations. The same description adds three more areas: app lifecycle bridging, the rejoin flow and callback handling. The Zoom plugin as a whole is a Claude plugin for planning, building and debugging Zoom integrations, and this skill is its piece for Contact Center work on iOS.